On a whiteboard, Lucía has drawn three boxes for her property management app: maintenance requests, lease questions and neighbor complaints. Each box is a separate way of handling messages with Claude. Tenants type into a single text field, and she has not worked out what sits between that field and the boxes.

The missing piece is the router component of a routing workflow, a pattern for applications built with the Claude API. User input goes to the router first. The router categorizes the request using an initial Claude call. Based on the category, it forwards the input to one specific processing pipeline.

In Lucía's app, a message about a leaking tap reaches the router, Claude picks from her three predefined categories, and the message moves on to the maintenance pipeline, which can have its own workflow, prompts or tools.